A retired librarian volunteers at a neighborhood center and has just started using Claude to draft event notices. Having never studied how to phrase a request to an AI model, he wants to know what a newcomer learns first.

In Anthropic's Prompt Engineering Interactive Tutorial, part of the anthropics/courses GitHub repository, the Beginner level consists of three chapters:

- Chapter 1: Basic Prompt Structure
- Chapter 2: Being Clear and Direct
- Chapter 3: Assigning Roles

Each of the three has a lesson and a set of exercises. Because the course is intended to be worked through in chapter order, he begins at `01_Basic Prompt Structure`, continues to Being Clear and Direct, and finishes the level with Assigning Roles. The Intermediate level picks up afterward, at Chapter 4.